**Q: We're planning an internal dashboard on how our organization uses Claude. Which analytics does the Anthropic Python SDK expose, and can I fetch one record by ID?**

Fourteen resources sit under `client.beta.organization.analytics` in the beta namespace: `summaries`, `users`, `apps.chat.projects`, `projects`, `connectors`, `plugins`, `skills`, `artifacts`, `usage`, `cost`, `usage_report`, `user_usage_report`, `cost_report` and `user_cost_report`.

Fetching by ID isn't available. Every one of these resources has a single method, `list(**params)`, and none offers `retrieve`, `create`, `update` or `delete`. Each `list` call sends a GET request to a path under /v1/organizations/analytics/. For example, `client.beta.organization.analytics.skills.list(**params)` calls GET /v1/organizations/analytics/skills, and the nested `apps.chat.projects` resource maps to GET /v1/organizations/analytics/apps/chat/projects.